The slow part of most bug fixes is usually the investigation, not the edit. Someone has to reproduce the failure and work out why it happens, and an engineer often can't do that without dropping planned work, so the report sits open in the engineering channel. Handing that investigation to Claude is a use for Claude Tag: once it is in the channel and the repository is connected, a reply to the report gets Claude started.